**Q: I told Claude something in one public Slack channel and assumed it would remember in our other public channels, like it used to. Why doesn't it?**

Claude Tag's memory in public channels changed, according to the Claude Code 2.1.268 release notes of September 10, 2026. Each public channel began keeping its own notes, and Claude no longer recalls notes that it saved in other public channels. Workspace notes were the exception: they stayed shared. So a note Claude saved in one public channel belongs to that channel and isn't recalled in another public channel, while notes kept at the workspace level remain shared.